**We run on Claude Platform on AWS, and our product is non-promptable. I read that this means no EFS eligibility checks, so can we just start?**

Ask your account team first. In the beta of Enterprise Frontier Safeguards (EFS) for customer traffic, exactly one path drops the per-customer eligibility check: a non-promptable offering (end users can't send open-ended prompts and get open-ended output) on Claude Platform, with your company holding the key and bucket. On that path, a single user profile, the API record whose ID each request carries, stands for your whole application.

Despite its name, Claude Platform on AWS counts as a cloud platform for this rule. Like any other cloud platform, it requires that conversation with your account team before you take this path.